**Tracing agent sessions, their resources and their threads**

An agent session on the API platform can change at three levels, and Anthropic's Compliance API activity feed (`GET /v1/compliance/activities`) has types for each. Attaching, updating or removing a session's resource is recorded as `platform_agent_session_resource_added`, `platform_agent_session_resource_updated` or `platform_agent_session_resource_deleted`. Archiving a thread inside the session is recorded as `platform_agent_session_thread_archived`. Creating, updating, archiving or deleting the session itself appears as `platform_agent_session_created`, `platform_agent_session_updated`, `platform_agent_session_archived` or `platform_agent_session_deleted`.

```
GET /v1/compliance/activities?activity_types[]=platform_agent_session_resource_added
```